**Deciding Whether Ocean Depths Fits a Document**

Ocean Depths is one of the themes in theme-factory, a skill in Anthropic's anthropics/skills repository on GitHub. A skill is a folder of instructions, scripts and resources that Claude loads for a specialized task, and this theme is defined in `skills/theme-factory/themes/ocean-depths.md`. Three questions help in judging whether it suits a piece of work.

*Is the document one of the kinds that the theme file recommends?* Under the heading "Best Used For", the file names four: corporate presentations, financial reports, professional consulting decks and trust-building content. A quarterly financial report falls within that list, and so does a deck that a consultant prepares for a client.

*Does the tone match?* The file calls Ocean Depths a professional and calming maritime theme, one that evokes the serenity of deep ocean waters. Work that is meant to feel composed and businesslike agrees with that description.

*Are two accents enough?* An accent is a color used alongside the background and text colors to set certain elements apart, and Ocean Depths defines two. Teal (`#2d8b8b`) is the accent for highlights and emphasis. Seafoam (`#a8dadc`) is the secondary accent, meant for lighter elements. A design that needs one color for stress and another for softer details is covered by this pair, while a design that calls for a third accent will find none defined in the theme.